Remote Control clients gained a live view of subagent work in Claude Code 2.1.251. When a subagent runs in the foreground, its tool calls and their results are streamed live to the client. The addition did not extend to background subagents, which still show status only. Because background is the default for subagents, a subagent left at the default reports just its status to a Remote Control client.